**Does session length change how much prompt caching helps an agent, or is the saving about the same everywhere?**

Length matters, and short sessions gain less. Anthropic's Claude Managed Agents tasks on Claude Haiku 5.5 (October 7, 2026) had a median of 4 requests per session. Most input tokens arrived as tool results on the second or third request, so they were read from the cache only once or twice. The caching factor, meaning cost with all input at the input price divided by cost with caching, came to 1.7 with each session priced alone. On the token counts as recorded it was 1.9, because each task's five attempts ran side by side and read each other's cache entries.